Docker Compose teardown of an MCP tunnel on Claude Platform (research preview) takes three actions. First, `docker compose down` stops the stack. Second, the tunnel is archived from the **MCP tunnels** list in the Claude Console. Third, stored keys and certificates are deleted:

```bash
sudo rm -rf data
```

Neither `config/` nor `docker-compose.yaml` holds secrets, so they can be kept for re-provisioning or removed as well. Claude Enterprise tunnel removal follows different steps.